**Troubleshooting: refused requests are not retried in the Anthropic PHP SDK**

*Symptom.* A message returns with `stopReason` equal to `'refusal'`, and no other model answers, although you expected a fallback (a retry on a second model).

*First, look at the refusal itself.* Such a response includes a `stopDetails` object whose `category` and `explanation` describe the refusal. Guard on both conditions before logging them:

```php
if ($message->stopReason === 'refusal' && $message->stopDetails !== null) {
    echo $message->stopDetails->category;
    echo $message->stopDetails->explanation;
}
```

*Cause 1: nothing was configured.* Fallbacks require opting in, and a refused request without them just stops. For Claude Fable 5.2, add the beta server-side `fallbacks` parameter where the provider supports it, or use `RefusalFallbackMiddleware` where it does not.

*Cause 2: the client cannot use the middleware.* `RefusalFallbackMiddleware` retries only `->beta->messages` calls. The Amazon Bedrock `MantleClient` and the Microsoft Foundry `Foundry\Client` lack `->beta` through at least version 1.22.0 of the SDK. With either client, your own code must detect the refusal and send the request again to the fallback model.

*Cause 3: the middleware setup is incomplete.* Check that the imports for `RefusalFallbackMiddleware` and `BetaFallbackState` point to `Anthropic\Lib\Middleware`, where both are defined. Check too that every conversation gets a single `new BetaFallbackState()` of its own, supplied through `requestOptions: ['fallbackState' => $state]`.